At a chain of dental clinics, the operations lead, Mei, wants to control which numbers each clinic can show when staff call patients. She asks the developer which permissions a tool needs to add, remove and list those numbers for a location.

In Zoom Phone these are a site's customized outbound caller ID phone numbers. The Zoom plugin in Anthropic's knowledge-work-plugins repository gives the granular OAuth scope, the permission string for each endpoint, in `skills/oauth/references/granular-scopes.md`. Adding numbers needs `phone:write:site_customized_number`, removing them needs `phone:delete:site_customized_number`, and listing them needs `phone:read:list_site_customized_number`. Each is used with an `:admin` or `:master` suffix, and the listing scope has `list_` in front of the resource name.

Using the `:admin` forms, the developer requests:

```
phone:write:site_customized_number:admin
phone:delete:site_customized_number:admin
phone:read:list_site_customized_number:admin
```